Getting Anthropic's macOS computer-use demo to its first task takes three steps: install dependencies and Chromium, write the API key to `.env`, and launch a TextEdit task that will take over the real mouse and keyboard.

```bash
python -m pip install -r requirements.txt && python -m playwright install chromium
echo "ANTHROPIC_API_KEY=<YOUR API KEY HERE>" > .env
python -m computer_use "open TextEdit and type hello world"
```

The README's safety caution should be read beforehand. Claude Code users have another route into the computer-use-best-practices quickstart in anthropics/claude-quickstarts: opening the folder there and running `/first-run` for a guided walkthrough.